**Where does `cache_control` go if I want the Claude API to pick the cache position for me? Every example I've seen nests it inside a text block.**

The nested form is an explicit breakpoint, where you choose the block yourself. For automatic prompt caching, `cache_control` is a top-level field of the request, alongside `system` and `messages`, and it isn't attached to any content block:

```json
{
  "cache_control": {"type": "ephemeral"},
  "system": [{"type": "text", "text": "<instructions>"}],
  "messages": [{"role": "user", "content": "<latest question>"}]
}
```

A breakpoint marks the end of the prompt prefix to be cached. With the top-level field set, the system puts that breakpoint on the last cacheable block, then advances it as later requests add turns to the conversation. Models and platforms without automatic caching reject the top-level field, so check availability for the one you call.